**`/readyz` and `doctor` after a self-hosted Agent Proxy restart**

The `/readyz` endpoint and the `doctor` subcommand verify Claude Code's self-hosted Agent Proxy on its VM after an update and restart. This request should print `200` within about 30 seconds:

```bash
curl -s -o /dev/null -w '%{http_code}\n' http://127.0.0.1:8081/readyz
```

Then run `doctor` as the proxy's account, with your unit's account and path:

```bash
sudo -u agent-proxy -H /var/lib/agent-proxy/.local/bin/claude self-hosted-agent-proxy doctor --key-file /etc/agent-proxy/agent-proxy-key
```

Its `pinned version:`, `API:`, and `proxy on this machine` lines should each show a check mark.